A hackathon left Tomás, who looks after his agency's Claude Platform account, with a pile of experimental add-ons that teammates registered and forgot. He wants an inventory, and then he wants the leftovers gone.

These items are skills, and the Anthropic Python SDK handles them in beta through `client.beta.skills`. For the inventory, `list(**params)` calls GET /v1/skills and returns a `SyncPageCursor[BetaSkill]`, the SDK's page type holding `BetaSkill` objects. For the cleanup, `delete(skill_id)` calls DELETE /v1/skills/{skill_id} and returns a `BetaDeletedSkill`.

```python
# client: Anthropic Python SDK client; params: the request parameters
page = client.beta.skills.list(**params)        # SyncPageCursor[BetaSkill]
removed = client.beta.skills.delete(skill_id)   # BetaDeletedSkill
```

Four methods are listed directly on `client.beta.skills`: `create`, `retrieve`, `list` and `delete`. Tomás should expect a different return type from `delete` than from `create` and `retrieve`, which both return a `BetaSkill`.